**`max_tokens` for the forced `schema_enforcement_failed` test**

`max_tokens` (`maxTokens` in Java and PHP, `MaxTokens` in C# and Go) needs a value of at least 1,024 when you send the recursive schema below to force `schema_enforcement_failed` on a Claude model later than Claude 5.5. With less, the request can stop at that limit first. The Claude API bills the test like any other request. Streamed or not, `content` holds only thinking or is empty, so cut-short JSON and strict tool calls aren't covered. Recursive schemas aren't supported outside this test.

```json
{
  "type": "object",
  "properties": {
    "next": { "$ref": "#" }
  },
  "required": ["next"],
  "additionalProperties": false
}
```